To keep a returning agent from repeating earlier reading, a prompt can split the work into what saved notes already cover and what is still missing. The Claude Cookbook's context engineering notebook does this for the Claude API memory tool (`memory_20250818`), which stores notes under `/memories` in storage run by the application. The instruction reads: "Use information from /memories for organisms already covered there; read source documents for any organism not yet captured". It closes the Session 2 prompt, a request to compare eight organisms that the notebook keeps in the Python variable `S2_TASK`.